**`server/discover` in MCP**

`server/discover` is the Model Context Protocol (MCP) request, in version `2026-07-28`, to which a server responds with its supported versions and capabilities. Capabilities are the features that the server supports, such as tool support, resource subscriptions and prompt templates. The call is optional. A client may make it before any other request when it wants up-front capability discovery.